When a customer is going to bring its own storage bucket and key, tell the customer to create nothing yet. A company offering Enterprise Frontier Safeguards (EFS) on Claude Platform on AWS, or on Claude Models on Google Cloud (Anthropic managed), first obtains the setup procedure from its Anthropic account team. The customer's work on its own bucket and key for EFS comes after that request.